Go code that displays expiry dates for files stored with the Claude Files API has to handle files that never received one. The Claude API Go SDK marks that case with the zero `time.Time`, which should be read as "this file has no expiry" and not as a real date in the past. The metadata field holding either that zero value or an actual expiry time is `ExpiresAt`. Work with it through `client.Files` and no beta header, which requires SDK 1.65.0 or later.